Two seats, down from five, is the smallest order allowed for a newly purchased Team plan for Claude, according to an Anthropic changelog entry on claude.com dated July 16, 2026. Before that change, a buyer of a Team plan needed at least five seats. Anthropic published the news under the heading "Team plans start at two seats," and the lower figure is stated for new Claude Team plans.